Which kind of input suits which choice? Priya, a product manager at a scheduling startup, asks this while planning a small tool for her team to settle corner roundness, whether cards have a border, and which font to use.

The design-playground template, part of the playground skill in the Playground plugin (GitHub repository anthropics/claude-plugins-official), matches a control to each type of decision in a playground, a self-contained HTML page with controls and a live preview. Sizes, spacing and radius get a slider, with border-radius 0–24px as the example. On/off features, such as showing a border or a hover effect, get a toggle. Choosing from a set, such as a font-family or an easing curve, gets a dropdown. For Priya's three questions, that means a slider for corner roundness, a toggle for the border, and a dropdown for the font.